`claude plugin install` in Claude Code v2.1.246 and later reports when it can't load the marketplace registry, `~/.claude/plugins/known_marketplaces.json`, the file that lists the plugin marketplaces you've added. With an empty registry file, for example, it prints `Failed to load marketplace configuration: JSON Parse error: Unexpected EOF`. Versions of Claude Code before v2.1.246 didn't report this failure from `claude plugin install`.